Raj watches spending for a startup that sells scheduling software, and he wants to check whether an agent is paying extra for quicker output. In the Anthropic Terraform provider (public beta), the `anthropic_beta_agent` data source reads a Claude Managed Agents agent and reports its inference speed mode in `model.speed`. The two available values are "standard", the default, and "fast", which provides significantly faster output token generation at premium pricing.

```hcl
data "anthropic_beta_agent" "scheduler" {
  agent_id = var.agent_id
}

output "speed" {
  value = data.anthropic_beta_agent.scheduler.model.speed
}
```

If Raj sees "fast", premium pricing applies. Not all models support `fast`, and an invalid combination of model and speed is rejected at create time.